Enabling compaction on a Claude API request from Go takes two settings on `anthropic.BetaMessageNewParams`, because the feature is in beta: one opts in to the beta and the other adds the edit. In the Anthropic Go SDK the opt-in is the string `compact-2026-01-12` in `Betas`, and the edit is a `BetaCompact20260112EditParam` placed under `OfCompact20260112`.

```go
params := anthropic.BetaMessageNewParams{
    Model:     "claude-opus-5-6",
    MaxTokens: 16000,
    Betas:     []anthropic.AnthropicBeta{"compact-2026-01-12"},
    ContextManagement: anthropic.BetaContextManagementConfigParam{
        Edits: []anthropic.BetaContextManagementConfigEditUnionParam{
            {OfCompact20260112: &anthropic.BetaCompact20260112EditParam{}},
        },
    },
    Messages: []anthropic.BetaMessageParam{ /* ... */ },
}
```